# The ZDR eligibility list: what it is and how to read a match

Companies that offer zero data retention (ZDR) on Claude to their own customers, termed end customers, must first establish who is eligible. One means is Anthropic's eligibility list, released as successive versions. Every version stands alone as a full CSV file and is identified by an ID with the `elst_` prefix. The platform's Agreement with Anthropic makes the list confidential, which restricts its use to eligibility checks and its circulation to those inside the organization who need it for them.

Not every platform receives the list. A company has to accept the Platform Zero Data Retention terms first. If the Claude API request that lists versions (beta `platform-efs-attestation-2026-11-05`) answers with 404, the things to check are that acceptance and whether the credential belongs to the organization serving end customers. Access can lag by a few minutes, and the account team handles a continuing error or an empty `data` list. Platforms whose end customers apply to Anthropic directly get no list, so for them the 404 is expected.

Matching turns on the identity of the company under agreement. A matching domain counts only when the listed legal name is that company. A matching name without a domain match counts after the platform verifies the same thing. With no match, the end customer isn't eligible through the list, although criteria that Anthropic approved in writing can still be applied, and a later version warrants another check.

The domain to compare is the company's primary one, never a personal email domain like `gmail.com`. Each legal entity, such as a subsidiary or a government agency, gets its own check. A listed parent covers its related entities only with Anthropic's written confirmation.